A server using MCP (Model Context Protocol) sampling, where the client produces LLM output at the server's request, can propose a system prompt such as `"You are a helpful assistant."`, but it cannot count on that text being used unchanged. The client MAY alter the prompt, and it MAY leave it out altogether. The proposal goes in the optional `systemPrompt` string of `CreateMessageRequestParams`, the params of `sampling/createMessage`. Protocol version 2026-07-28 defines this field while marking sampling deprecated under SEP-2577.